The **Client authentication** tab of a Linked billing (beta) OAuth app in the Claude Console defines which tokens identify the app's back end. First select the **Identity provider**, the issuer that signs those tokens, such as AWS, Google Cloud, or Kubernetes. **Register a new issuer** adds another. Then either set a **Subject pattern** that the tokens match in their `sub` claim, or set claim conditions under **Advanced match options**.